**I assumed single sign-on and company-wide Claude Code settings were Enterprise-only. We're a small shop that wants to start this week. Is the Teams plan too limited?**

That assumption is wrong on both counts. Claude for Teams includes SSO (single sign-on) as well as server-managed settings, which configure Claude Code across the whole organization. The plan also comes with collaboration features, admin tools and billing management.

Claude for Teams is self-service, and it is the plan best suited to smaller teams that need to get going quickly, which describes your situation. Claude for Enterprise adds different things: domain capture, role-based permissions and compliance API access.